Byte-for-byte agreement with what Anthropic committed is guaranteed for some fields of a verified Access Transparency event, not for all of them. The guaranteed ones are those serialized deterministically into the event's entry in the beta transparency log on Claude Platform, an entry known as a leaf. `workspace_uuid` is served on events but no leaf version contains it, so the proof says nothing about it. Newly added event fields stay unproven in the same way until a leaf version takes them in.